Worried that a refused request would leave her agent waiting forever, a developer at a climbing gym wrote a fallback. Whenever the membership agent asks for a function it isn't permitted to use, her code sends back the text "not allowed" as though it were the function's output.

That fallback can go. In Claude Managed Agents, the agent's request for a custom tool (a function her client runs) is an `agent.custom_tool_use` event. If its `evaluated_permission` is deny, the server answers the call itself. The client neither runs the tool nor sends a `user.custom_tool_result`. A TypeScript SDK loop therefore needs working branches only for the other two values:

```typescript
switch (event.evaluated_permission) {
  case "allow":
    // run the tool and send user.custom_tool_result
    break;
  case "ask":
    // send user.tool_confirmation; run the tool only if approved
    break;
}
// On deny, do nothing: the server answers the call itself.
```